**A Stop button leaves request timings unfinished**

Marek added a Stop button to his recipe assistant. When a cook presses it, his Python code quits reading Claude's streamed reply. Afterwards, some of those requests never get a finished timing in his traces.

The Claude Python SDK's OpenTelemetry tracing (beta; span names and attributes can change between versions) ends a streamed request's span, its timed record, only when the stream is fully read or closed. Code that stops reading early has to close the stream, or the span stays open. The `with` block around `messages.stream()` closes it:

```python
with client.messages.stream(
    model="claude-sonnet-5-5",
    max_tokens=2000,
    messages=[{"role": "user", "content": "Suggest a lentil soup recipe."}],
) as stream:
    for text in stream.text_stream:
        if stop_pressed():  # Marek's own function
            break
        print(text, end="", flush=True)
```

A stream closed early finishes with span status UNSET rather than OK, so Marek should expect UNSET on stopped replies. Backends treat UNSET as success.